`enduser.id` and `enduser.directory_id` are the two keys in this Claude Code managed settings example, which adds a user's email address and directory ID to each OpenTelemetry event:

```json
{
  "env": {
    "OTEL_RESOURCE_ATTRIBUTES": "enduser.id=jdoe@example.com,enduser.directory_id=S-1-5-21-..."
  }
}
```

The pairs are separated by a comma inside one `OTEL_RESOURCE_ATTRIBUTES` string in the `env` block. The value is set per user, and it matters for sessions on a direct API key, Amazon Bedrock, Google Cloud's Agent Platform, or Microsoft Foundry, where `user.id` identifies only the installation.